**Q: Suppose an agency we never listed publishes something that matters to us and Reg Monitor doesn't report it. My understanding is that's on our setup rather than a fault in the feed. Fair?**

That matches how the README of Reg Monitor, the regulatory-feed template in Anthropic's claude-for-legal repository, puts it: "Missing a regulator is a configuration bug, not a feed bug." The `materiality-filter` worker reads the `## Regulators we watch` table in the regulatory-legal configuration, and that watchlist is a coverage assertion made by the deploying team. A regulator that is not on it may still publish something material. Teams are expected to add or remove regulators in the table as their footprint changes.